An administrator reads about Claude remembering context between chats and wonders why her company's members don't get the newer version that friends at other firms describe. Months ago, her organization set its own limit on how long chats are kept.

That limit, a custom data retention period, is the thing to check. Organizations with a custom data retention period that covers chats get Claude's new memory experience only when the new unified Claude experience is on. For her organization, the unified experience has to be on first. A second restriction affects a different group: the new memory experience isn't available to organizations with HIPAA or public-sector agreements. She should confirm that her organization has neither kind of agreement, since either one rules out the new memory experience.